Uploading to a Cloud Storage bucket with a Google Cloud service account key through the self-hosted Agent Proxy for Claude Code takes a separate entry such as `/upload/storage/v1/b/<bucket>/`, because `/storage/v1/b/<bucket>/` alone doesn't cover uploads. Each value has to identify a bucket or a project and finish with a trailing `/`. These values are the key's path prefix. Don't count on it to confine BigQuery: the data that a BigQuery job can reach is not restricted by the prefix.